**Q: I suspect retries are behind our Claude app's worst response times. Will the eval's timing field show that?**

A: It won't. The eval runner scaffold writes a `latency_s` value for each row, and that value excludes both the time spent waiting between retries and the attempts that failed. A percentile computed from `results.jsonl` inherits the same gap, because it is built from those values.

When retries may be part of the slow tail (the slowest requests in the distribution), record the retry waits and the failed attempts separately from `latency_s`. With both records in hand, you can check whether the slow tasks in your Claude-powered app are the ones that retried.